The `departureDate` field in SEP-1303, a Model Context Protocol (MCP) proposal created 2025-08-05, is a TypeScript `zod` schema for a flight booking tool. A regex enforces dd/mm/yyyy, and `superRefine` then adds a custom issue through `ctx.addIssue` when the date is in the past.

```typescript
departureDate: z.string()
  .regex(/^\d{2}\/\d{2}\/\d{4}$/, "date must be in dd/mm/yyyy format")
  .superRefine((dateStr, ctx) => {
    const date = parseDateFr(dateStr);
    if (date.getTime() < Date.now()) {
      ctx.addIssue({
        code: z.ZodIssueCode.custom,
        message:
          "Dates must be in the future. Current date is " +
          formatDateFr(new Date()),
      });
    }
    return true;
  })
  .describe("Departure date in dd/mm/yyyy format");
```

The message ends with the current date.